# Questions and answers: defaults a Claude Code mod can change

A mod is a Claude Code plugin whose hooks call the mods API through `$`. Some of its limits are defaults that can be adjusted.

**My build command takes two minutes. Can `$.process.run` wait for it?**
Yes, with a longer timeout. The default is 30 seconds and the longest allowed is 10 minutes. Output has a cap of 4 MiB for `stdout` and another 4 MiB for `stderr`. Look at `isStdoutTruncated` and `isStderrTruncated`, which are `true` when the matching stream was cut.

**How many tokens can `$.model.complete` be allowed?**
Its `maxTokens` is 1024 when you leave it alone. You can set it as high as 64,000 or the model's output limit.

**Can a toast stay on screen longer?**
`$.ui.toast` displays for 4 seconds, and passing `{ timeoutMs }` changes that. In the classic renderer, a newer toast from the same mod can take the place of an older one that is visible or queued.

**How much time do `session.end` hooks have?**
They get as long as the SessionEnd hook budget, 1.5 seconds unless you change it. That figure covers all `session.end` hooks together, not each one. It's counted from the moment your settings `SessionEnd` hooks finish.

**One of my tests needs 8 seconds. What should I do?**
Set `timeoutMs` in that test. Otherwise `claude plugin test`, which runs files ending in `.test.ts` or `.test.tsx`, allows 5 seconds for one test.